**Glossary: rate-limit terms for Claude Managed Agents (beta)**

**RPM (requests per minute).** The unit in which Claude Managed Agents endpoints are throttled. Each RPM limit is scoped to the organization.

**Create operation.** A call that makes a new Agent, Session or Vault, such as `client.beta.sessions.create` in Python or TypeScript. This group is allowed 300 RPM per organization.

**Other operation.** Any call on Agents, Sessions or Vaults that does not create one, such as retrieving or listing. This group is allowed 600 RPM, double the create allowance.

**Environment operation.** Any call on the Environments resource. Creating and reading are not split into separate groups here: all operations share 60 RPM per organization, the lowest figure among the Managed Agents groups.

**Max concurrent.** A cap on how much runs at the same time, as opposed to how much runs per minute. Environments have a cap of 5, and they are the only Managed Agents endpoint group with one listed.

**ITPM/OTPM.** The organization's standard input and output tokens-per-minute limits. The RPM limits above are separate from these Messages API token limits, but a Managed Agents workload is subject to both. Calling an endpoint spends RPM, and the model inference that happens inside a session spends ITPM/OTPM.

**Tier-based rate limits.** The standard Claude API limits. Files and Skills endpoints are governed by these, even when an application uses them alongside Managed Agents. A file upload is therefore not counted against the 300, 600 or 60 RPM figures.